An unfamiliar financial term can be explained in the same reply that applies it to a person's own accounts. For example, a user can ask what an APR is and what theirs has cost this year; Claude first explains the term, then totals the interest charged. These plain-language answers, based on balances and transactions, come from Personal Finance in Claude, which Anthropic announced on November 5, 2026.